**From shared rules to enforced rules**

To confirm that merged organization-wide approval rules reach other repositories, change a matched file in a pull request against a repository that has no policy file of its own, and see whether the **Claude Approvals** check appears. Enforcement then takes two actions. The check has to be made required in every repository that the rules match. The policy file in `claude-config` also has to lose the line that keeps it reporting only, if present, which is `mode: observe`.